**What's the catch with the bundled sign-in provider?**

*The console on self-hosted Claude Managed Agents requires single sign-on, and I hear the release ships a stand-in. Anything I should know before enabling it?*

The release does include a mock sign-in provider so you can try the console on the Docker Compose stack. The catch is serious: whoever reaches the provider receives an administrator's token. "Whoever" covers more than you at the keyboard. On Docker Desktop, the sandbox containers that run the agent's tools can reach it. Under some Docker Engine releases before 28.3.3, other machines on your network can as well. Put only throwaway data in a stack that uses it. Trying the console is optional, so you can skip the provider and keep working through the `ant` CLI.